Over several months, a researcher named Ingrid set up half a dozen tool servers in the Claude Desktop chat app on her Mac. She has now installed the Claude Code CLI and is about to retype each one by hand.

Claude Desktop, the chat app, is a different app from Claude Code, and it keeps its MCP (Model Context Protocol) servers in `claude_desktop_config.json`. The Claude Code CLI has a command that copies servers from that file:

```bash
claude mcp add-from-claude-desktop
```

The command is for macOS or WSL, so Ingrid's Mac qualifies, and a colleague working in WSL could run it too. After the copy, she can run `claude mcp list` from her shell to see the servers Claude Code now knows about and whether each one connects.